Priya runs a small subscription software company and keeps her revenue numbers in an analytics service. She would like Claude to see those numbers while she works, but she does not want an assistant that can alter her records.

Her analytics service is Baremetrics, and the Claude marketplace lists a plugin with that same name. The Baremetrics plugin gives Claude read-only access to Baremetrics SaaS analytics, where SaaS means software sold as a service. Its listing names six areas of data: metrics, customers, subscriptions, plans, charges, and events.

Because the access is read-only, Claude can look at that data through the plugin but cannot change it, which matches what Priya asked for. To set it up, she opens the plugin's page at claude.com/marketplace/plugins/baremetrics and selects "Add to Claude".